**Async method names in the Anthropic Python SDK**

`AsyncAnthropic.close()` shows the naming rule for async methods in the Anthropic Python SDK (`anthropics/anthropic-sdk-python`). According to the repository's CLAUDE.md contributor guide, a method on an `Async*` class keeps the name of its sync counterpart, and the `a<name>` pattern is not used. The name `aclose` has one permitted place: where an outside protocol names it, such as `httpx2.AsyncByteStream`.

```python
AsyncAnthropic.close()   # the name the SDK uses, not aclose()
```